Luca uses a toolchain that none of the sample projects in the Anthropic SDK for TypeScript repository covers yet, and he wants to contribute one. He looks for a central list to register it in.

The ecosystem test runner picks up any directory that has a `project.json`, so Luca creates `ecosystem-tests/<name>/project.json`. Its fields are:

- `description`: what the project covers.
- `steps`: commands, written as argv arrays, run in order after install.
- `packageManager`: `npm`, `pnpm`, `yarn` or `bun`, which decides the install command.
- `requires`: binaries that must be on `PATH`, for example `["deno"]`.
- `minNodeVersion`, `perNodeVersion` and `knownFailure`: all optional.

Installation happens before the steps and follows from `packageManager`, so Luca's `steps` hold the commands that come after it.